**No SSH prompts and refused hosts on Windows**

If `ssh` shows no prompts during a Claude Desktop remote session on Windows and turns away any host with no recorded key, Windows may be blocking the app's sign-in helpers. These programs land in a different folder after every update, so the application control rule is written for the publisher `Anthropic, PBC`, with product name and file version left open to any value. The helpers it must cover are `claude-ssh-askpass.exe`, `claude-ssh-broker.exe`, and `claude-ssh-proxy.exe`.